**My employer just moved us to Claude Enterprise, and a coworker told me nobody at the company can ever see what I type or upload. Is she right?**

She is mistaken. On Claude for Work plans, both Enterprise and Team, the organization's designated Primary Owner can request access to a member's user data through data exports. An export may contain your conversations with Claude, the files you uploaded and your usage patterns.

This ability is part of the Primary Owner's role in managing each member's Work account and all data associated with it. If you have questions about data privacy in your account, Anthropic encourages you to contact your organization's account owner or owners.